`claude --continue` and `claude --resume` bring back a Claude Code terminal conversation that you left connected to Remote Control through `claude --remote-control` or `/remote-control`:

```
claude --continue
claude --resume
```

The general rule is to resume the conversation in the place you started it. For a conversation begun in the Desktop app or VS Code, resume it there. Should Remote Control be off at that point, `/remote-control` reattaches the conversation to its existing claude.ai session.